Managed Agents appears as an available API for Anthropic SDK OpenTelemetry tracing on exactly three platforms. They are the Claude API, Claude Platform on AWS, and Claude Models on Google Cloud (Anthropic managed). All models are covered on each of the three. For Managed Agents, the SDK's spans describe the requests that your code sends, for example the events that it sends to a session. The other four platforms that support SDK tracing list only the Messages API.